With unified Claude (chat and Claude Cowork in one message box) now the default in current Claude Desktop versions for organizations on Amazon Bedrock, Google Cloud, or Microsoft Foundry, a message sent from a device that can run Cowork starts a Cowork session. Anthropic's guidance on session retention settings under this default pairs two names: an admin who has configured `chatSessionRetentionDays` should configure `coworkSessionRetentionDays` too.